**Staying at a fixed level and still reaching the end**

A parking app's team has settled on `medium` effort (the control for how much the model thinks) for its Claude Sonnet 5.5 coding agent, but the agent keeps stopping partway to check in. Higher effort is the first fix to try. To keep the level unchanged, the team adds this to the system prompt:

```text
Keep working until everything the user asked for is done, and only stop to ask when you can't go on without the user or before a risky step.

When the work the user asked for is done and checked, stop and report. Don't add features, tests, files, docs, or refactors that weren't asked for. If you think one would help, mention it at the end instead of doing it.
```

Claude Sonnet 5.5 then carries more work through at `low` and `medium`, so those sessions run longer and cost more. The prompt doesn't replace the team's own rules about risky or irreversible actions. Their rule against dropping payment tables stays in the system prompt.